`resume_reason` is a field in the TypeScript Agent SDK that explains why a turn continues an earlier turn that a restart interrupted. Claude Code sets it on turns that continue an interrupted one under `CLAUDE_CODE_RESUME_INTERRUPTED_TURN`. An application reads it to separate the continued turn's reply and result from those of the interrupted attempt. The value is a short lowercase token, for example `interrupted_turn`. The field requires Agent SDK v0.3.268 or later.